Rafael copied a bug-escalation example into his team's email assistant, clicked it as a test, and nobody on his development team received anything. He cannot find an input for the recipient either.

The example is `forward_bugs_to_engineering`, a TypeScript action template (a one-click chat operation) from the Actions Specification (v2) of the email-agent demo in `anthropics/claude-agent-sdk-demos`. The recipient is not a parameter. The handler hardcodes it and sends with `context.sendEmail`, passing `to`, `subject` and `body`:

```typescript
const engineeringTeam = "engineering@company.com";

await context.sendEmail({
  to: engineeringTeam,
  subject: `[${priority}] Bug Report: ${affectedFeature} - ${email.subject}`,
  body: forwardBody
});
```

Rafael needs to replace `engineering@company.com` with his team's address. Here `forwardBody` is the composed message text. The subject starts with the priority in brackets, so a checkout problem might arrive as "[P1 - High] Bug Report: Checkout - Card declined twice".